**What users type, what Claude Code fetches, and what users read**

Most plugins listed in a Claude Code marketplace need three questions answered in their `marketplace.json` entry. The text in front of the `@` in an install command, such as the one below, comes from `name`. The place Claude Code gets the files from is set by `source`, written as a relative path string when the plugin sits within the marketplace directory and as a source object when it lives elsewhere. The line people read beside the plugin while browsing in `/plugin` is `description`.

```bash
claude plugin install my-first-plugin@my-marketplace
```